Anthropic's `k12-lesson-differentiation` skill, in its science reference, accepts several printed below-level scaffolds that leave the thinking to students. A partial model template is a structured diagram students populate, not a completed diagram they label. A guided data table has column headers and units pre-filled, and students enter observations, not the interpretation. A structured observation sheet carries explicit prompts such as "Draw what you see. Label any changes. Circle anything unexpected." Vocabulary support consists of word banks or brief glossaries at the top of the task, at header level, with everyday-language definitions.